**If I use `WithRawResponse` in the Anthropic C# SDK to read headers, I lose the typed `Message` and have to parse the JSON by hand, right?**

No. `WithRawResponse` is the prefix that exposes the headers, status code and raw body of a Claude API response, and for a non-streaming call you can still get the typed C# object from that same response by awaiting `Deserialize()`. In this example, `client` is an `AnthropicClient` and `parameters` is a `MessageCreateParams`:

```csharp
using System;
using Anthropic.Models.Messages;

var response = await client.WithRawResponse.Messages.Create(parameters);
Message deserialized = await response.Deserialize();
Console.WriteLine(deserialized);
```

`Deserialize()` is the method for non-streaming responses. Streaming raw responses use `Enumerate()`, which produces an `IAsyncEnumerable`.